**Isn't Claude Cowork desktop-only? A coworker says she uses it on her phone, and I assumed she was confusing it with something else.**

She may well be using it there, because Claude Cowork also runs on web and mobile for many plans. On desktop, it's available on every paid plan: Pro, Max, Ultra, Team, and Enterprise.

Web and mobile access depends on the plan. Pro, Max, Ultra, and Team plans have it, and on Team it's in beta. Enterprise plans get Cowork on web and mobile only when an owner enables it. An Enterprise user can therefore have Cowork on desktop and still lack it in a browser or on a phone until an owner turns it on.